**What's the smallest Claude Team plan I can buy these days?**

Two seats, for a new plan. Anthropic's changelog on claude.com announced on July 16, 2026 that a new Claude Team plan can be bought with as few as two seats. The previous minimum was five seats, so the entry point dropped by three. The changelog entry is titled "Team plans start at two seats," and its checkout image shows an order for 2 Standard seats alongside the notice that Team plans have a minimum of 2 seats. The two-seat floor applies when the Team plan is purchased on claude.ai, in the locations where the Team plan is available.